Writing Sealed Safety Data into your Amazon S3 bucket and reading it back are separate jobs in customer-owned storage for Enterprise Frontier Safeguards, which is in beta. Anthropic's writes under `slab/` and `media/` go through the IAM role whose name ends in `ingest`, which can call `kms:GenerateDataKey` and `kms:Decrypt` with your bucket's KMS key. Reading and listing `slab/`, `media/`, and `slab-manifest/`, with `kms:Decrypt` alone, is the job of the role whose name ends in `read`.